**Auditing or blocking mid-session settings changes in Claude Code**

Enterprises that wanted to audit changes to Claude Code configuration files for security, or optionally to block settings changes, were given a hook event for this on February 19, 2026. It fires while a session is under way, at the point when configuration files change. Claude Code 2.1.49 introduced the event under the name `ConfigChange`.